**Which signing service does the Anthropic legal plugin include?**

DocuSign. The Legal Productivity Plugin, part of Anthropic's knowledge-work-plugins repository, includes a DocuSign MCP server for its e-signature category. Inside the plugin's files this category appears as `~~e-signature`, a placeholder for whichever signing tool the user connects. Adobe Sign is listed as another option for the same category. Because the plugin describes workflows by category, and any MCP server in a category works, a legal team that signs documents with Adobe Sign can connect an MCP server for it in place of DocuSign.